`trigger` and `keep` share one shape in a `clear_tool_uses_20250919` edit: each is an object holding a `type` and a `value`. `trigger` sets the threshold past which the Claude API starts clearing tool results, and `keep` sets how many tool uses remain afterward. In this Python edit, clearing starts when 30,000 input tokens are exceeded and 3 tool uses are retained:

```python
{
    "type": "clear_tool_uses_20250919",
    "trigger": {"type": "input_tokens", "value": 30000},
    "keep": {"type": "tool_uses", "value": 3},
}
```

The edit belongs in the `edits` list of `context_management` and requires the context editing beta, `context-management-2025-06-27`.